**What does the OCR helper in the research-agent demo's PDF skill actually return: one string per page, or something else?**

It returns a single string. The helper is `extract_text_with_ocr(pdf_path)`, from the PDF skill's REFERENCE.md in the research-agent demo of anthropics/claude-agent-sdk-demos, where it serves as the OCR (optical character recognition) fallback for scanned PDFs. It converts the PDF to images with `convert_from_path(pdf_path)`, passes each image to `pytesseract.image_to_string(image)`, and appends every result to one variable, `text`, which it returns at the end.

```python
import pytesseract
from pdf2image import convert_from_path

def extract_text_with_ocr(pdf_path):
    images = convert_from_path(pdf_path)
    text = ""
    for i, image in enumerate(images):
        text += pytesseract.image_to_string(image)
    return text
```